**Overriding an exported token without unsetting it**

An `ANTHROPIC_AUTH_TOKEN` or `ANTHROPIC_API_KEY` value left in the environment need not be cleared to run one Claude API command under different credentials. Provided the latest version of the `ant` CLI is installed, a named profile chosen on the command line outranks either variable for that command. The global flag that makes the choice is `--profile`, shown here with an example profile called `team-b`.

```bash
ant models retrieve --model-id claude-opus-5-6 --profile team-b
```